**Don't I have to put the memory beta header into `betas` myself before `anthropic_beta_memory` will work?**

No. The `anthropic_beta_memory` data source, which the Anthropic Terraform provider uses to read a text document from a memory store, always sends `agent-memory-2026-07-22` in the `anthropic-beta` header. You do not need to list that value.

The optional `betas` argument, a List of String, is for extra values. Whatever you put there goes into the `anthropic-beta` header in addition to `agent-memory-2026-07-22` and in addition to the `betas` set on the provider itself. The header therefore combines three things: the value that is always sent, the provider's `betas`, and the data source's `betas`.